When your browser or app loses contact with a Remote Control session, yet Claude Code on your computer is running and displays no failure, the next move depends on how you launched it. For an interactive session, simply wait, since the connection comes back automatically when the computer is awake and has network access. The exception has a time limit of roughly 10 minutes: after an outage of that length on an awake machine, the process quits and needs a restart. That limit belongs to server mode, which you start with `claude remote-control`.